**Finding Commerce Layer orders by day, currency, bundle or promotion**

Viewing an organization's Commerce Layer orders by day, by currency or by bundle has a dedicated tool in each case: `orders-by-day`, `orders-by-currency` and `orders-by-bundle`. Orders tied to one promotion are the subject of `orders-associated-with-a-specific-promotion`. Two further tools concern the most recent orders, namely `latest-archived-orders` and `latest-placed-orders-from-customers-with-specific-email-domains`. These six order queries come with the Commerce Layer Metrics MCP server, which users can add to Claude from the Claude marketplace.